**Don't JWT libraries check issuer and audience automatically?** *I've always called verify with just the keys. A reviewer flagged that on our Sign in with Claude integration, and I think they're being fussy.*

Your reviewer is right. Most libraries verify the signature and confirm that `exp` is in the future without being asked. Many of them look at `iss` (the issuer) and `aud` (the audience) only when you supply the values to compare against. When you validate the ID token from Sign in with Claude, a Beta Service that can still change, pass `https://identity.anthropic.com/users` as the expected `iss` and your app's client ID as the expected `aud`. Reject the token if either differs. The `nonce` claim is a separate check, which you make in your own code.